**Which claude.ai account to use for Claude Code**

A person whose team admin sent an invitation should log in to Claude Code with the claude.ai account that the invitation was for, which is how members of Claude for Teams or Claude for Enterprise authenticate. A person who subscribes signs in with their own claude.ai account instead, and that applies to the Claude Pro, Claude Max and Claude Ultra subscriptions.